A contractor for a ski resort operator is writing a client library with two modules. One reads the history of who did what in Claude, and the other downloads staff chats and project files. She wants a test environment that exercises both.

A sandbox that reaches every Compliance API endpoint consists of two organizations under the same parent: a Claude Enterprise sandbox organization and a Claude Console organization linked to it. Each module then gets its own kind of key. The history module queries the Activity Feed, the record of resource events such as logins and file uploads, with an Admin API key that an organization admin creates in Claude Console. The download module calls the chat, file, project, and session endpoints with a Compliance Access Key, which the primary owner or an organization owner creates in claude.ai.